To turn a design into a spec for developer handoff in Claude Cowork, the skill to run is /design-handoff. When the job is distilling user research into themes, insights and recommendations, the matching skill is /research-synthesis. Both ship in the Design plugin, whose skills are a starting point that already follows the order of sections expected in most design reviews.